A bookkeeper with little spare time opens Anthropic's catalog of AI lessons and cannot tell which ones suit the way he spends his day. He would rather have Claude suggest a route than browse through everything.

The Claude Academy Skill is meant for that. Claude Academy is Anthropic's educational resource for learning to use AI, with courses, tutorials, and use cases. Anthropic's post of August 20, 2026 says that a user can install the Claude Academy Skill to have Claude recommend courses or learning paths from Claude Academy based on how the user works. The condition is installing the skill first. This option sits alongside the recommendations Claude Academy itself gives, which are based on areas of interest and completed learning. The bookkeeper can find the courses at academy.claude.com.